An open-source maintainer gets reports that her Claude Code plugin's analyzer fails on some machines, usually because part of the plugin's own setup is missing. She wants the shortcut to check for its pieces before starting.

Plugin resource validation, a pattern in the command-development skill of the plugin-dev plugin, covers this case:

```markdown
---
description: Run plugin analyzer
allowed-tools: Bash(test:*)
---

Validate plugin setup:

- Script: !`test -x ${CLAUDE_PLUGIN_ROOT}/bin/analyze && echo "✓" || echo "✗"`
- Config: !`test -f ${CLAUDE_PLUGIN_ROOT}/config.json && echo "✓" || echo "✗"`

If all checks pass, run analysis.
Otherwise, report missing components.
```

The frontmatter line `allowed-tools: Bash(test:*)` scopes bash to `test` commands. The slash command checks the script with `test -x` and the config with `test -f`, echoing ✓ or ✗ for each. `${CLAUDE_PLUGIN_ROOT}` resolves to the plugin's absolute path. If all checks pass, the example runs the analysis, and otherwise it reports the missing components.